**Q: Writing a switch over the `type` in `purview_sensitivity_labels` from the Compliance API. What should the default branch do if I get a value I've never seen?**

Treat it as an answer that is not known. In the response of the Claude Compliance API's Get file metadata endpoint (`GET /v1/compliance/apps/chats/files/{claude_file_id}`), `purview_sensitivity_labels` reports the Microsoft Purview sensitivity labels a file had at upload. The field is one of Found, NotApplicable, Unreadable, NotChecked or null.

When `type` holds a value your code does not recognize, the default branch should record the file's label status as unknown. It should not mark the file as labeled or as unlabeled. Only `found` with an empty `labels` list means that the file had no label.